**Q: I heard the bio-research plugin's risk assessment skill uses a single-cell project as a cautionary example. What was wrong with it?**

The example is a single-cell RNA-seq (scRNA-seq) project on enteroendocrine cells. The skill scores assumptions from 1 (very likely) to 5 (very unlikely) and notes how many months each takes to test. Two assumptions in this project score 5. "New cell types can be validated experimentally" is rated Risk 5 at 24 months, and "Knockout will yield biologically relevant phenotype" is rated Risk 5 at 30 months. Anthropic's skill labels that combination, two risk-5 assumptions at 24+ months, a red flag: both very unlikely assumptions would go unanswered for two years or longer.